The owner of a used bookshop is learning Rust by writing a small program that turns a seller's message into a catalog entry. The struct is done, but the top of the file and the entry point are still blank.

A program that uses structured outputs (schema-shaped JSON from Claude) in the Claude Rust SDK takes `Client` from `anthropic`, while `MessageCreateParams`, `MessageParam` and `Model` come from `anthropic::types::messages`:

```rust
use anthropic::{
    Client,
    types::messages::{MessageCreateParams, MessageParam, Model},
};
use schemars::JsonSchema;
use serde::Deserialize;

#[derive(Debug, Deserialize, JsonSchema)]
struct Book {
    title: String,
    signed: bool,
}

#[tokio::main]
async fn main() -> anthropic::Result<()> {
    let client = Client::from_env()?;
    let prompt = "Extract the book: a signed copy of River Songs.";
    let params = MessageCreateParams::builder()
        .model(Model::ClaudeOpus5_6)
        .max_tokens(1024)
        .messages([MessageParam::user(prompt)])
        .build();
    let response = client.messages().parse::<Book>(params).await?;
    println!("{:?}", response.parsed_output?);
    Ok(())
}
```

The entry point is async, carries `#[tokio::main]` and returns `anthropic::Result<()>`. `Client::from_env()?` creates the client, and `MessageParam::user(prompt)` builds the user turn.